Claude Tag read-only mode restricts channel and workspace administration by people. With the mode on, a person cannot set up a channel or remove one in claude.ai's administrative settings, and cannot disconnect a Slack workspace in claude.ai. The mode is an organization setting intended for teams whose scripts or Terraform call the Claude Tag API, a beta open only to Claude Enterprise organizations.